`simple-icons`, the offline npm package of brand icons that S&P Global's funding-digest skill tries first for logos, covers about 43% of typical deal flow companies by the skill's estimate. The skill, in the anthropics/financial-services repository, describes coverage as strong for major tech brands such as Stripe, Anthropic, Databricks, Snowflake, Discord, Shopify, SpaceX, Mistral AI and Hugging Face, and weaker for niche fintech, biotech or early-stage companies.